**Messaging or interrupting one teammate in Claude Code**

To send a message straight to a single teammate in a Claude Code agent team (experimental), pick it with the up and down arrow keys and press Enter, which opens its transcript. Pressing Escape while that transcript is on screen stops the turn the teammate is currently taking; otherwise, the same key just clears your selection. All of this happens from the list of teammates under the prompt input in the team lead's terminal, which is called the agent panel.